Recording that an account lost a champion takes a note made with `commonroom_create_object` (objectType Note, organizationId), limited to what the data shows and including dates. The same tool creates a champion's record, while `commonroom_update_object` changes an existing champion's title and company and adds contacts or accounts to segments. A missing segment is made with `commonroom_create_segment`, and a new company not yet in Common Room gets saved. All of these writes happen after seller approval in the watchlist skill of the Common Room plugin.